A software architect is designing an assistant that has to chat casually, carry out actions that must be correct, and quietly pull structured data from what was said. She doubts that one model should do all three.

Juno, an AI health assistant for people with chronic illness, splits this work across a mix of Claude models. Claude Sonnet carries the everyday conversation, the daily check-ins where someone describes how they're feeling. Claude Opus takes the tool calls where accuracy matters most; a tool call is an action the agent performs, such as updating a medication log. Underneath each conversation, Claude Haiku reads the transcript, extracts symptoms and patterns, and scores them on Juno's own severity scale. Each model in Juno therefore has a distinct job: talking, acting, or extracting.